A product designer needs to talk with twenty customers about a confusing checkout flow. A colleague in recruiting mentions an AI interviewer she found in the Claude marketplace, and the designer assumes it is only for job applicants.

The tool is Qode's Tracy AI Interviewer, and its listing covers the designer's case too. According to the Claude marketplace listing, Tracy AI Interviewer runs one-to-one AI video and audio interviews for hiring, recruiting and candidate screening. The same listing says to use it for user research and customer interviews, with a natural two-way conversation with each participant. So the recruiter and the designer can use the same plugin for different work: each tells Tracy AI Interviewer who they are interviewing and what they want to find out.